An admin at a publishing company wants Claude, working in Slack, to read only certain addresses on an internal style-guide server. Her first draft uses shell-style wildcards and tries to match `?lang=en` at the end of the URL.

She is writing a domain entry in the Claude Tag API (beta, Claude Enterprise organizations only). A domain entry is a rule in a Bundle that allows or blocks requests, and its `match.path_patterns` list selects paths. Each item is read as an RE2 regular expression, so she must rewrite her wildcards in RE2 syntax. The expression is tested against the decoded path of the request with the query string removed, so `?lang=en` is never available to match. This request body allows the guide pages:

```json
{
  "match": {"hosts": ["example.com"], "path_patterns": ["^/guides/"]},
  "action": {"type": "allow"}
}
```